**Raising effort for the hard part of a session**

Most moves in a chess coaching app need only a quick comment, but now and then the student reaches a tangled endgame that deserves deeper work. The developer's plan is to end the chat and open a new one with different settings.

A new conversation is unnecessary. In the Claude Messages API, a message with `role: "system"` inside the `messages` array can carry `output_config.effort`, which changes the effort level partway through the conversation. This capability, called per-message effort, is in beta.

The coach appends such a message when the endgame begins. If its `content` is empty and it only sets `output_config.effort`, it may follow any turn, though it goes after everything already sent. If it also holds text, or sits next to a system message that does, it must obey the stricter placement rule for system messages with content, or the request returns a 400 error.